`medium` is the default effort level in the Claude Messages API for four models: Claude Opus 5.6, Claude Opus 5.5, Claude Sonnet 5.6 and Claude Haiku 5.5. Each remaining model that supports the effort parameter, the control for how many tokens Claude spends, defaults to `high`. Passing a model's default explicitly produces exactly the behavior of leaving the parameter out. Managed Agents applies a default that differs from these for some models.